**Q: While browsing our feed from the Claude Compliance API I spotted a type called `anthropic_access`. Does that mean one of our members logged in to something at Anthropic?**

It describes access in the other direction. On `GET /v1/compliance/activities`, the activity type `anthropic_access` records that an Anthropic employee accessed customer data under a permitted access reason. The person doing the accessing works for Anthropic and is not a member of your organization.

To list only these activities, pass the type to the `activity_types[]` filter:

```
GET /v1/compliance/activities?activity_types[]=anthropic_access
```

The additional fields returned for this type are described in the endpoint's response `data` schema.